# Questions and answers: read-level quality in nf-core/atacseq

These answers come from the nf-core/atacseq 2.1.2 reference in Anthropic's bio-research plugin, and they concern mapped, mitochondrial and duplicate reads.

**What share of reads should map?**
The reference rates a mapped-read share above 80% as good. A share of 60-80% is acceptable, and anything below 60% is poor.

**How many mitochondrial reads are too many?**
More than 40% is rated poor. The acceptable band is 20-40%, and a library with less than 20% is good.

**Does the pipeline keep mitochondrial reads?**
It does not by default, since `--keep_mito`, the parameter for keeping them, defaults to false. The companion parameter `--mito_name` gives the name of the mitochondrial chromosome and defaults to chrM.

**Where are the cutoffs for duplicates?**
Duplicates below 30% are good, 30-50% are acceptable and above 50% are poor.

**What does a high duplicate rate mean?**
The troubleshooting advice says that high duplicates are normal for low-input samples. It adds that the pipeline removes duplicates by default.

**What other problems does the troubleshooting advice cover?**
It covers two more. For low FRiP (the fraction of reads in peaks), it recommends checking library complexity in `plotFingerprint/`, because low FRiP may indicate over-transposition. For a run that yields few peaks, it suggests lowering the threshold with `--macs_qvalue 0.1` or using `--narrow_peak false` to get broader peaks.